**My understanding is that Zoom Client View's leave event has reason codes that tell apart someone being kicked out and someone leaving by choice. Does it?**

It does. The `onUserLeave` event of the Zoom Meeting SDK Web Client View, subscribed to with `ZoomMtg.inMeetingServiceListener`, has nine reason codes. Removals are 6 KICK_OUT_FROM_MEETING and 7 KICK_OUT_FROM_WAITING_ROOM. A user's own departure is 2 SELF_LEAVE_FROM_IN_MEETING, 3 SELF_LEAVE_FROM_WAITING_ROOM or 4 SELF_LEAVE_FROM_WAITING_FOR_HOST_START, depending on where the user was. The remaining codes are 0 OTHER, 1 HOST_ENDED_MEETING, 5 MEETING_TRANSFER and 8 LEAVE_FROM_DISCLAIMER.